**`us.anthropic.claude-opus-5-6` belongs in the URL**

`us.anthropic.claude-opus-5-6` is a model ID for Claude's US regional endpoint on Amazon Bedrock. In a cURL call to the InvokeModel API, it appears in the URL between `/model/` and `/invoke`, and the JSON body has no `model` field:

```bash
curl https://bedrock-runtime.us-west-2.amazonaws.com/model/us.anthropic.claude-opus-5-6/invoke \
  --aws-sigv4 "aws:amz:us-west-2:bedrock" \
  -u "$AWS_ACCESS_KEY_ID:$AWS_SECRET_ACCESS_KEY" \
  -H "x-amz-security-token: $AWS_SESSION_TOKEN" \
  -H "content-type: application/json" \
  -d '{
    "anthropic_version": "bedrock-2023-05-31",
    "max_tokens": 1024,
    "messages": [{"role": "user", "content": "Hello, world"}]
  }'
```

The body holds three fields: `anthropic_version`, `max_tokens` and `messages`.